When a user types a URL into a message to a Managed Agents agent on Amazon Bedrock, that text counts by default as a source of URLs for the `web_fetch` tool. To stop user messages from contributing fetchable URLs, an Anthropic Terraform provider configuration switches the choice from "all" to "none", the only other value. The attribute that carries it on `anthropic_beta_bedrock_agent` is `web_fetch.url_sources.user_input`.

```terraform
url_sources = {
  user_input = { none = {} }
}
```